# Plan review: network assumptions in a Claude Tag rollout

A draft plan for Claude Tag, the Claude app in Slack, made four statements. Each needs correcting.

> "Turn on the open-internet switch so Claude can call a public weather API."

There is no such switch. A channel sandbox reaches only allowed hosts. For one public API, an Owner or a Claude Tag admin adds its hostname as a domain to a bundle, the set of access attached to the channel. Broad web access requires an Owner to pin an environment whose network access level is **Full access** on the scope. Allow-all egress is a `*` domain entry, which admits requests that go through Agent Proxy to any host, on the ports and with the methods it allows.

> "Leave search engines out of Domains to disable web search."

Web search runs on Anthropic's servers, not from the sandbox, so Domains entries and egress settings don't govern it. No setting disables it for channel sessions, and the web search capability setting in claude.ai admin settings applies to claude.ai chat. A search opens no new path out of the sandbox, because its requests reach Anthropic the way model traffic already does.

> "Switch workspace search off."

That isn't possible. Claude can search public channels by keyword like any Slack user. **Channels Claude can search** narrows this to channels Claude is in. Full history is readable only where Claude has been added, and search is unavailable in channels that include guests.

> "Our IP allowlist limits who can message Claude."

The IP allowlist and tenant restrictions, available on the Enterprise plan, don't cover Slack messages, which arrive from Slack's servers rather than the sender's network. They still apply on claude.ai.